Logins at a pest control company go through an identity server that lives only on the office network. A developer has routed the service-visit server to Claude and asks an Owner to add it the usual way. One check comes first.

On a Claude Enterprise MCP (Model Context Protocol) tunnel, an OAuth authorization server needs its own route, a name mapped to its internal URL, if it's inside your network or its source-IP allowlist blocks Anthropic. Its current state decides how the custom connector is added in claude.ai:

| Authorization server has | Do this |
| --- | --- |
| No route | Set up OAuth sign-in in place of the standard steps. |
| A route, no split metadata | Set the **Tunnel OAuth configuration** in place of the standard steps. |
| A route and split metadata | Confirm that `authorization_servers` in the MCP server's `/.well-known/oauth-protected-resource` lists that route's hostname, then use the standard steps. |